Maximum Skill upload size, one of the limits on custom Agent Skills in the Claude API, is 30 MB. A custom Skill is a directory with a `SKILL.md` file plus any supporting scripts or resources. The figure applies to all of those files combined, not to each one separately, and it is measured uncompressed. A bundle can be sent as a zip archive or as individual file objects, and the total has to stay under the limit either way.